**Opus and Fable Compared**

Anthropic's July 24, 2026 article on Claude model selection acknowledged that the choice between Opus and Fable may not seem clear on the surface, because both excel at coding, long-running agents and knowledge work.

| | Opus | Fable |
|---|---|---|
| Position | It is Anthropic's powerful class for reasoning-intensive enterprise tasks. | It is one package of Mythos, Anthropic's most capable class, which has frontier capabilities across domains. |
| Strengths Anthropic cites | Opus models consistently rank among leading models on benchmarks such as GDPval-AA (knowledge work) and Terminal-Bench 2.1 (agentic coding). | The Mythos class is especially capable at coding, long-running agent tasks and problems AI has not reliably handled before. |
| When to choose it | Its speed and price profile may make it the better choice if it already clears the quality bar. | It is the answer if evals or internal testing show Opus struggling on some tasks. |

Benchmark scores alone may not separate the two. Anthropic says that in real-world situations larger models such as Fable tend to have more wisdom, creativity and writing skill, even though their benchmark scores are similar to those of models such as Opus.

A benchmark is a set of pre-determined tasks or scenarios with known solutions, often for a specific domain. It can be a helpful directional guide across model classes and providers. The difficulty is saturation: powerful models such as Opus and Fable can solve almost all of the questions on the test. In those cases Anthropic recommends using the models on real workloads or testing them with the organization's own evaluations. These are typically a curated set of problems drawn from production, including hard tasks where current tools fall short, judged by success criteria that the team defines.